The program coordinator of a family law clinic keeps templates in shared online folders, while the students discuss their cases in team chat channels. She asks whether the clinic's AI plugin can read from either place, or whether it reaches only legal research tools.

It has connectors for both, provided the clinic uses Google Drive and Slack. The legal-clinic plugin in Anthropic's claude-for-legal repository, titled Claude for Law School Clinics, ships with a general set of connectors listed in its `.mcp.json` file. The Slack connector can search messages, read channels and find discussions. The Google Drive connector can search, read and fetch documents.

These two are distinct from the plugin's legal research connectors, CourtListener and Descrybe, which are the ones its citation guardrails depend on.